**Q: Before I rely on the DrugBank plugin in Claude, I want to know where its answers come from. Can I trace a result back to something?**

DrugBank says you can. The plugin connects Claude to Biopharma OS, which DrugBank's Claude marketplace listing describes as built from decades of continuous curation. According to that listing, Biopharma OS links scientific and commercial data into one deeply connected knowledge graph, and it gives deterministic results that you can trace back to their origin. These are DrugBank's own claims about its product. On the practical side, the connector's `explore_schema` tool returns the data schema, and `run_query` returns structured results.